**Seeing which roles an organization has in the Claude Compliance API**

To find out which roles exist in an organization, a caller of the Claude Compliance API sends a GET request to the organization's `roles` path and puts the organization's identifier in place of `org_uuid`:

```
GET /v1/compliance/organizations/{org_uuid}/roles
```

The path ends at `/roles`, with nothing further after it. The API reference on platform.claude.com calls this operation List Compliance Roles and documents it on its Roles page.